`UpdateSession` is the IAM action on Claude Platform on AWS for writing to an existing session. It authorizes these routes:

- `POST /v1/sessions/{id}`
- `POST /v1/sessions/{id}/events`
- `POST /v1/sessions/{id}/resources`
- `POST /v1/sessions/{id}/resources/{id}`
- `DELETE /v1/sessions/{id}/resources/{id}`
- `POST /v1/sessions/{id}/threads/{id}/archive`

A policy that denies `aws-external-anthropic:Create*`, `Delete*` or `Archive*` does not match this action. Under such a policy, sending events, adding or deleting session resources, and archiving session threads remain allowed.